**Q: We've been tidying up our custom Agent Skills on the Claude API, and one has a name nobody likes anymore. Could I just edit the name in the frontmatter when I push the next version?**

Not as part of a new version. A custom Agent Skill has a `SKILL.md` file whose YAML frontmatter holds a `name` and a `description`. When you create another version of an existing Skill, the `name` in the `SKILL.md` you upload has to be the same as the name the Skill already has.

So if the Skill's current `name` is `dcf-analysis`, the next version's frontmatter must also say `dcf-analysis`. Check that line before uploading, and include the Skill's full set of files, since each version is a complete snapshot.